**Package list for Cowork on Linux? Both architectures, please.**

Cowork, the part of the Claude desktop app for longer agentic work, runs its tasks in a virtual machine on Linux (beta) and needs QEMU plus UEFI firmware packages. The set depends on the architecture:

- **x86_64:** `qemu-system-x86`, `ovmf`, and `virtiofsd`
- **arm64:** `qemu-system-arm`, `qemu-efi-aarch64`, and `virtiofsd`

Ubuntu 22.04 is an exception for one package. That release has no `virtiofsd` package, so you won't find it to install, and the Claude desktop app uses a bundled copy of it there.